**`allow_mcp_servers` in environment networking**

`allow_mcp_servers`, set to `true` in an environment's networking, switches off a host check in Claude Managed Agents (beta). The check applies to `limited` environments at session creation. It looks at the MCP servers declared by the session's agent and by the saved agents in `subagents.predefined_agents` and `workflows.predefined_agents`, and creation fails with a 400 error if any server's host is missing from `allowed_hosts`. Those two lists belong to the `multiagent_20261001` type, which isn't available on Amazon Bedrock.